**"Getting started with Claude"**

"Getting started with Claude" is an introductory resource on Claude Academy, placed under "Start here" on the Claude product page. It covers three subjects. The first is what Claude can do. The second is how to write a first prompt. The third is how to set up a task that uses the person's own files and tools.